To get a change made to an artifact without leaving it, a Claude user looks to the artifact's corner, picks the Claude icon there, and writes out the desired change. This route is available only on an eligible artifact that the user can edit. Anthropic's Claude changelog described it on November 30, 2026 as the way to use the beta called "Ask Claude from inside an artifact," then rolling out to some Pro, Max, and Ultra accounts.